In Claude Managed Agents, `inference_geo` is set in an agent's model configuration. It pins the geography that serves model requests for the sessions running that agent. The pin can be overridden for a particular session at the time the session is created. An agent with no pin follows the workspace's default inference geo, the fallback geography for inference, on each request.